**Does Claude Code improvise its repairs when it fixes code that invalidates `thinking` blocks? And is everything patched in bulk, then tested at the end?**

Neither. In the Fix step of `/claude-api preserved-thinking-migration`, the `claude-api` skill replaces each prefix edit with the matching pattern from "Change tools or instructions without failing the prefix check". A prefix edit is a change to the `system` prompt, `tools`, or earlier messages, which under preserved thinking invalidates a later `thinking` block.

Measurement happens after each fix, not once at the end. Measuring means replaying your captured sessions with `"drop_block"` to see which conversations lose blocks. Replays are real Messages API requests at the model's normal rates, and the skill states the cost and asks for approval before sending them.